For a pilot program at an airline, eight crew schedulers should each get a row in a progress table, including those who have saved no directions for Claude. The current script downloads everyone, discards most rows and still misses some of the eight.

Two filters on the Compliance API's user preferences endpoint (beta, Claude Enterprise only, scope `read:compliance_user_data`) solve this. By default it lists members with at least one value set and not withheld. `include_unset=true` widens that to every current member, with `null` for unset or withheld values. `user_ids[]` narrows either list to at most 10 users.

```bash
curl --fail-with-body -sS -G \
  "https://api.anthropic.com/v1/compliance/organizations/$ORG_UUID/user_preferences" \
  -H "x-api-key: $ANTHROPIC_COMPLIANCE_ACCESS_KEY" \
  -H "anthropic-version: 2026-10-21" \
  --data-urlencode "include_unset=true" \
  --data-urlencode "user_ids[]=user_01WxYzAbCdEfGhJkMnPqRsTu"
```

Every later page must repeat the same `include_unset` and `user_ids[]` values. Changing or dropping them returns 400 Bad Request.